An assistant general counsel fields the same requests from executives every quarter: may they sell shares now, do they need permission first, and is there a way around a closed period? She wants her company's rules written down where her assistant can read them.

The cold-start-interview skill in the corporate-legal plugin (part of Anthropic's claude-for-legal repository) gathers these rules through three insider trading policy questions in its Public Company module. It asks when trading windows are open relative to earnings. It asks who is covered by pre-clearance requirements, either all officers and directors or a broader list. It asks what the process is for a blackout exception if one is ever needed.

The questions run only if the module is active, and her answers are written to `## Public Company` in the config. To refresh them after a policy change, she runs:

```
/corporate-legal:cold-start-interview --module public
```